**Q: We use Claude Platform OAuth for both customer billing and sign-in. Does "connection" mean the same thing in each case?**

The general meaning is shared: a connection is the record of a link to your app, and its ID starts with `ocon_`. What differs is the pair of things that it links.

- **A customer's connection** ties the customer's Claude organization (their organization account with Anthropic) to one of your user profiles, the records in your own organization that stand for customers.
- **A sign-in connection** ties a person's Claude account to your app.

The difference carries over to access tokens. A customer's access token can bill only that customer, while a sign-in connection's access token can't bill anyone. Claude Platform OAuth is a beta service, and its behavior can change.